Choosing which buckets and encryption keys apply to Claude Models on Google Cloud (Google managed), for a project or for one user profile, is a sensitive action on Claude Platform. The Claude Console setting **Allow API keys to perform sensitive actions** opens many such actions to API keys, but a Console Admin API key stays excluded from this one because no user or service account owns it. The requests in question are the `data_controls` requests.